Someone at a drone-mapping company wants to turn a clever Claude Code debugging session into a conference slide. The developer who exports it notices that one tool result shows a config file in full, database password included, and wonders whether a cleanup step was skipped.

No such step exists. The Compliance API, available to Claude Enterprise organizations, rebuilds a local session's transcript from the Claude API calls it captured. `GET /v1/compliance/apps/sessions/local/{session_id}/messages` returns user prompts, assistant text, tool calls, and the text portions of tool results as they were sent. Size truncation is the only change made to that text. URLs, credentials, and personal data are not masked, so a password printed by a tool call stays in the transcript. Handle everything this endpoint returns as sensitive, and read an excerpt closely before it goes onto a slide.